To keep total usage credit costs predictable no matter what limits individual members or seats have, an Owner on a Claude Team or seat-based Enterprise plan can put one monthly ceiling over everyone. Any adjustment applies right away. The control is "Adjust limit" under Usage and spend limits in Organization settings > Usage; typing an amount and confirming with "Set spend limit" creates the ceiling, while "Set to unlimited" lifts it. This ceiling is the organization-wide spend limit.